The continuation path for mixed tool turns in the Claude API has three steps: run each client `tool_use` block, return `tool_result` blocks for those calls only, and send the same `tools` array again. A mixed turn is one where Claude calls an Anthropic-run server tool together with a client tool that your code runs. The path stays correct when there is no mixing, since a turn containing only client `tool_use` blocks is continued in exactly this way.